# Worked Example: A Prompt for a Youth Nonprofit's AI Policy

Claude Academy's example prompt for drafting an AI usage policy with Claude comes from a mid-sized nonprofit with 75 staff and 200 volunteers that provides youth mental health services. Each part has a job.

**It opens with an investigation.**

> First, use Research to find examples of AI policies from other nonprofits, particularly those serving vulnerable populations or working with youth.

The writer wants to see the governance frameworks emerging in the sector and the specific protections other organizations are implementing before any drafting starts.

**Next come the organization's circumstances.** The prompt says the nonprofit works with minors aged 12 to 18, handles health information, family data and personal stories, has donors who expect transparency about technology, employs staff whose AI skills vary widely, and worries about bias affecting vulnerable populations.

**The outline is spelled out in five parts:**

- Governance structure: who approves tools, risk assessment, oversight
- Data privacy and protection: permitted data, beneficiary and donor safeguards, retention and deletion
- Appropriate use cases: approved, prohibited (clinical decisions, automated beneficiary assessments) and gray areas for case-by-case review
- Staff guidelines: training, verification, escalation to humans, documentation
- Ethical considerations: bias, transparency, mission alignment, community impact

**Formats close the request.**

> I need a comprehensive policy document (Word) and a simpler version for our website (md). Make these professional and board-ready with sophisticated formatting.

Here "md" means Markdown. Naming both formats asks Claude for a full document for the board and a lighter text for the public website.